To work out whether a declared tool is currently offered in a Claude Messages API conversation, read the request from top to bottom. Begin with the `tools` entry: the tool starts out offered unless it has `defer_loading: true`, in which case it starts withheld. Then follow the `role: "system"` messages in order, because each change counts only from its own position onward. One block type withdraws the tool, and another surfaces a deferred tool or re-offers a withdrawn one. These are `tool_removal` and `tool_addition`, the blocks of mid-conversation tool changes (beta, header required, supported models only).